Create, Update, Delete, Deactivate and Other are the Open Cybersecurity Schema Framework (OCSF) 1.6.0 operations that an attestation event can report. Create (`activity_id` `1`, `type_uid` `300401`) means `attested`. Update (`3`, `300403`) covers `changed` and `renewed`. Delete (`4`, `300404`) means `cleared`, and Deactivate (`11`, `300411`) means `lapsed`. Anything else becomes Other (`99`, `300499`) and is named in `activity_name`. These values come from the `action` field of the Anthropic Compliance API activity `org_security_control_attestation_updated`.